PLAN.md, the 2026-10-08 audit plan for the support-desk example in anthropics/single-agent-loop-kit, calls "Think step by step" in the returns prompt old-model scaffolding and treats the same line in the router prompt likewise. It says the router's "MUST NEVER answer yourself" rule is removed at the first fold. Three conflicts in the router's rules are flagged: orders before shipping versus shipping first for timing, returns first versus cross-domain requests, and "concise" versus a mandatory closing line.